Dry mouth, bradycardia, fever, injection site reactions and shifts in laboratory data can give away which treatment a participant is receiving, leaving the blinding imperfect. One way to manage this is to assign endpoint measurements to study staff kept from anything that could disclose group assignment. Actual or potential problems of this kind should be named in the protocol, with any plans to gauge their magnitude or handle them, according to Section 6.3 of the NIH-FDA Phase 2 and 3 protocol template in Anthropic's anthropics/healthcare GitHub repository.